**Q: I've written plenty of scrapers by hand. If I let the Bright Data plugin guide me through building one in Claude Code, what process does it follow?**

The plugin's scraper builder skill walks you through a 6-phase workflow, which the Claude marketplace listing describes as a way to create production-ready scrapers. The listing describes the workflow as running from requirements gathering and site reconnaissance to selector extraction, pagination handling and final assembly. That names five steps along the way rather than itemizing all six phases. To launch the guided builder in Claude Code, the Bright Data listing suggests this prompt:

```
Build me a scraper for product listings on this site
```